Marta administers her company's Claude organization. A product team wound down last quarter, and Claude still holds settings and history for that team's Slack channel. She wants that record gone, and she wants to do it from a script.

The Claude API offers this through Remove Slack Channel, a beta organization endpoint for Claude Tag. It removes one Slack channel from Claude Tag:

```
DELETE /v1/organizations/claude_tag/slack_channels/{id}
```

Marta replaces `{id}` with the channel's identifier, which starts with `slch_`. The channel's `enabled` setting must not resolve to `true`, so she sets it to `false` on the channel first; otherwise the request is refused with 400. She also confirms with the team that nobody needs the old material, because nothing that the endpoint deletes can be restored.